**Q: My company keeps adopting AI tools, and legal is expected to track them, approve them and check the vendor paper. What does Claude for Legal have for that?**

The `ai-governance-legal` plugin has four commands for this work:

- `/ai-governance-legal:ai-inventory` keeps an EU AI Act per-system inventory that tracks each system's role and risk tier.
- `/ai-governance-legal:use-case-triage` classifies an AI use case as approved, conditional, or no.
- `/ai-governance-legal:aia-generation` runs an AI impact assessment in house format.
- `/ai-governance-legal:vendor-ai-review` reviews vendor AI terms against your governance positions.

Their output is a draft for attorney review. The repository's README also states that the plugins do not represent Anthropic's legal positions.